The `examples/` directory of the anthropic-sdk-go repository accepts new examples for the Anthropic SDK for Go at the path `examples/<your-example>/main.go`. Each one is a `package main` file with a `main` function:

```go
package main

func main() {
  // ...
}
```

Once the file exists, the example is run with the following command, where `<your-example>` stands for the name of the new directory:

```sh
$ go run ./examples/<your-example>
```